**`query()` and sessions in the Claude Agent SDK**

`query()` begins a new session on every call by default, in both the Python and TypeScript Claude Agent SDK. A subagent's transcript is accessible only when you resume the same session in which the subagent ran. To get back to it, capture `session_id` during the first call and give it to the next call through the `resume` option.

```typescript
const options = {
  allowedTools: ["Read", "Grep", "Glob", "Agent"],
  agents,
  resume: sessionId
};
```